**`openWorldHint`**

`openWorldHint` is an optional `bool | None` field of `ToolAnnotations`, the Python Agent SDK class that describes a tool's behavior. Its default is `True`, which indicates that the tool interacts with external entities, as a web search tool does. A value of `False` indicates that the tool's domain is closed, as with a memory tool. Like the other hints, it shouldn't be relied on by clients for security decisions.

```python
from claude_agent_sdk import ToolAnnotations

ToolAnnotations(openWorldHint=False)  # closed domain
```